The team behind a crossword-clue generator wants to tune how much effort its Claude agent applies. A developer adds `effort` next to `name` and `system` in the agent definition, then notices that no such top-level field is among the agent's configuration fields.

In Claude Managed Agents the setting belongs inside `model`. That required field of `agents.create()` takes two forms: a bare Claude model ID string such as `"claude-opus-5-6"`, or an object with `id` that also takes `speed`, `effort` and `inference_geo` (which pins inference geography). In TypeScript, where `chosenEffort` holds the team's effort value:

```ts
const agent = await client.beta.agents.create({
  name: "Clue Writer",
  model: { id: "claude-opus-5-6", effort: chosenEffort },
});
```

The same object is where `speed` or `inference_geo` would go. An agent that needs none of the three can keep the plain string.